A rate limit or API error can stop verifier agents from checking a claim during a research run in Claude Code. A claim left unchecked this way is not treated as refuted; it appears in the final report listed as unverified. Claims that were checked and didn't survive are filtered out. This handling belongs to `/deep-research`, the bundled workflow that needs the WebSearch tool. Like other dynamic workflows, it runs on paid plans (Pro via `/config`), the Anthropic API, Amazon Bedrock, Google Cloud's Agent Platform and Microsoft Foundry.